One container per session is the rule whenever your own workers for a self-hosted Claude Managed Agents server do more than a local experiment. The container needs access to its session only, so it must never receive the environment key, which the server accepts for every session in the environment. Its image has to satisfy the requirements for a custom sandbox image. The command inside it is `ant beta:worker run`. Running all sessions' tools in one process, with a lone `ant beta:worker poll`, is the other pattern, and it is limited to local experiments.